# Prepaid billing events in the Claude Compliance API activity feed

The Claude Compliance API lists an organization's compliance activities through `GET /v1/compliance/activities`. Each activity is an object whose `type` names what happened. Five types cover automatic replenishment of prepaid funds, and they fall into two families.

The first family is auto-recharge for an API prepaid organization. `prepaid_auto_recharge_disabled` records that auto-recharge was disabled, and `prepaid_auto_recharge_updated` records that its settings were updated. The update activity can carry two numbers. `threshold_amount` is the amount that triggers a recharge, and `target_amount` is the target recharge amount. Both are expressed in minor units rather than whole currency units, and both are optional and nullable, so either can be missing or null.

The second family is auto-reload of prepaid usage credit, which has three types:

- `prepaid_extra_usage_auto_reload_enabled` records that auto-reload was enabled.
- `prepaid_extra_usage_auto_reload_disabled` records that auto-reload was disabled.
- `prepaid_extra_usage_auto_reload_settings_updated` records that its settings were updated.

None of these three schemas lists an amount field. A settings update for usage credit auto-reload therefore shows that a change occurred, while the corresponding auto-recharge update can also show the amounts.

All five types share a common set of fields. `actor` is always part of the object and is an `APIActor`, a `UserActor`, an `UnauthenticatedUserActor` or one of 9 more actor types. `type`, `id` and `created_at` are optional. `organization_id` and `organization_uuid` are optional and can also be null. For `prepaid_auto_recharge_disabled` and the three auto-reload types, these common fields are the whole schema.